**Defining "quality" before you trade anything for speed**

Any attempt to make a Claude API application faster changes something: the model, the prompt length or the output length. Each change needs a quality check, and a quality check needs a definition.

The Claude Cookbook's latency optimization notebook shows the shape of such a check. It is runnable, it constructs a latency eval around a sample agent, and it lives at https://platform.claude.com/cookbook/latency-optimization-latency-optimization. The notebook does not switch on every technique together. It introduces them singly and confirms that output quality remains above a threshold, which is a minimum acceptable level.

Suppose an application answers questions about meeting transcripts. One candidate technique is Claude Haiku 5.5 at `low` effort, its cheapest and fastest level. In Python:

```python
import anthropic

client = anthropic.Anthropic()

message = client.messages.create(
    model="claude-haiku-5-5",
    max_tokens=1024,
    output_config={"effort": "low"},
    messages=[
        {
            "role": "user",
            "content": "In 2 sentences, state what this meeting decided: [transcript]",
        }
    ],
)
print(next(block.text for block in message.content if block.type == "text"))
```

The `max_tokens` value of 1024 leaves room for thinking. Following the notebook's method, this change would be evaluated alone before a second one, such as a shorter prompt, is tried.

For this application, quality largely means not reporting decisions that nobody made. Three hallucination-reduction approaches address that, and they combine: permitting Claude to express uncertainty, anchoring responses in direct quotes, and checking claims through citations. Applied here, Claude may say that the transcript does not settle a question, answers rest on quoted lines from the meeting, and each stated decision is verified by way of a citation. That citation check is itself one of the techniques for minimizing hallucinations, and it also gives the team something concrete to examine when deciding whether the faster configuration cleared the threshold.